**Deciding what to bundle in a Claude skill**

To work out which files a new Claude skill should carry, look at each concrete example of its use and ask two things. How would this be done from scratch? And which scripts, references, and assets would be helpful if the same workflow came up again and again? The answers form a list of reusable resources for the skill. Anthropic's skill-creator skill, found in the financial-analysis plugin of the financial-services repository on GitHub, sets out this method as Step 2 of its six-step creation process.